**Q: Am I right that auto receptionists and call queues in Zoom Phone are managed under `phone:write:admin`?**

A: Yes. The Zoom plugin's classic OAuth scopes reference, kept in `anthropics/knowledge-work-plugins`, places those call-routing APIs under `phone:write:admin`, the scope for viewing and managing all users' phone information. For auto receptionists it lists Add an auto receptionist, Update an auto receptionist, Update auto receptionist IVR and Delete a non-primary auto receptionist. As that last name says, the delete API is for auto receptionists that are not the primary one. Call queues get Update call queue details and Delete a call queue. Group call pickup is covered by Add a group call pickup object and Delete group call pickup objects.